Before each planning meeting, CTO Adaeze draws trend lines by hand from GitHub: merges per person, how many involved Claude Code, and who merges most. Her company is on Claude for Teams.

With contribution metrics enabled, a public beta feature on Claude for Teams and Claude for Enterprise plans, the Claude Code analytics dashboard at claude.ai/analytics/claude-code includes three charts that match her sketches. "Total PRs per user" divides the pull requests merged per day by daily active users. "PRs with Claude Code" compares each day's merged PRs with Claude Code against **All PRs**. "Leaderboard" lists the top 10 users by **All PRs** count and gives the percentage of each user's PRs made with Claude Code. The ranking follows total pull requests, so the person in first place does not necessarily have the highest Claude Code percentage.